**Claude is halfway through a long task in Slack. Will it stay on the old token until it finishes if I rotate the Bundle credential now?**

No. Once you rotate a Bundle credential's secret through the Claude Tag API (beta, Claude Enterprise organizations only), Claude Tag starts using the new secret within about a minute, and that includes work that's already in progress.

The switch isn't instant, so order your steps around it. Send the update with the new secret first, leave the old secret valid at the outside service, wait a few minutes, and only then revoke the old one there. An update through the API keeps the credential's ID, so anything in your pipeline that refers to that ID continues to work after the rotation.